The organizational readiness assessment matrix in Anthropic's Enterprise AI Transformation Guide is a self-evaluation tool that an organization uses before its first few AI pilots. It scores the organization on eight dimensions: executive commitment, data infrastructure, technical capabilities, change management, cross-functional collaboration, AI/ML maturity, risk and compliance, and budget and resources. The guide intends the results to help an organization determine its optimal transformation path.